Subtotal: For Brands has one stated prerequisite: a Subtotal account with an active plan. To set up this Claude marketplace plugin, the user signs in with their Subtotal dashboard credentials and then chooses the team to connect. The plugin brings into Claude the verified purchase history that consumers have chosen to share with the brand from their retailer accounts.